**Q: I just re-authorized the Wingspan plugin in Claude. I think that's one of the times I'm supposed to run `connect`. Am I right?**

You are. The `connect` component of the Wingspan plugin checks the Wingspan connection and reports who it is signed in as. Its description names three occasions for running it: after installing the plugin, after re-authorizing, and whenever you want to confirm that Claude is reading the right Wingspan account. Re-authorizing is the second of those, so run it now and compare the signed-in identity that it reports with the account you meant to use.